**Allowed, dropped or rejected: three outcomes of one stale thinking block**

Suppose a harness re-renders its system prompt partway through a conversation with Claude Fable 5.1. Under preserved thinking, each later `thinking` block now fails the Messages API's prefix check, which compares the block's signature with the conversation sent. Every request below carries the `thinking-binding-controls-2026-08-01` beta header, and the setting that differs is this field:

```json
"thinking": {"type": "adaptive", "block_binding": {"prefix_mismatch_behavior": "drop_block"}}
```

| | Field unset, no error returned | `"drop_block"` | `"error"` |
|---|---|---|---|
| The block | Reaches the model unchanged | Is removed | Request is rejected before any output |
| Billing of the block | Billed | Not billed | No response is generated |
| Report | `thinking_mismatch_allowed` entry | `thinking_dropped` entry | 400 message |

**Allowed.** This outcome is possible on Claude Fable 5.1, for example. The response's `input_transformations` array gets an entry for every block after the edit, always with reason `prefix_binding_mismatch`. Requests that set the field never see this type. Anthropic's replay script `drop_block_probe.py` always sets it, so the script takes such an entry as evidence that the field was stripped en route, counts the turn as not evaluated and marks the run inconclusive.

**Dropped.** An entry such as `{"type": "thinking_dropped", "path": "messages.7.content.0", "reason": "prefix_binding_mismatch"}` locates the block in the `messages` array as sent. Dropped blocks are unbilled under any reason.

**Rejected.** The 400 reads, for example:

```text
messages.7.content.0: Invalid `signature` in `thinking` block. The block is bound to a different conversation. Remove the block, or set `thinking.block_binding.prefix_mismatch_behavior` to "drop_block".
```

Sending the same body again produces the same failure.